# Briefing for Reviewers: Inputs and Invocation of a Claude Code Slash Command

This briefing is for someone reviewing a teammate's slash command, a Markdown prompt file with optional YAML frontmatter for configuration. It draws on the command-development skill of Anthropic's plugin-dev plugin.

**Two frontmatter fields to look at**

| Field | Type | Default | Purpose |
|---|---|---|---|
| `argument-hint` | String | None | Documents expected arguments for autocomplete |
| `disable-model-invocation` | Boolean | false | Prevents the SlashCommand tool from programmatically calling the command |

A hint looks like `argument-hint: [pr-number] [priority] [assignee]`. It records the command's interface, aids discovery and tells users what the arguments mean. The second field belongs in commands that should only be invoked manually, written as `disable-model-invocation: true`.

**Argument handling**

The skill asks four things of the prompt. It should check that required arguments are present, suggest defaults when they are missing, explain the format it expects, and consider edge cases of missing or invalid arguments. In the skill's example below, `$1` stands for the first argument, and a usage message appears when no PR number is supplied.

```markdown
$IF($1,
Review PR #$1,
Please provide a PR number. Usage: /review-pr [number]
)
```

**File references**

Commands include file contents through the `@` syntax. A reviewer following the skill's advice confirms that the paths are clear and explicit and that they are project-relative. The command should also handle a missing file gracefully. Where it works on file patterns, the skill suggests considering the Glob tool.